**Travelers and AI in the software development lifecycle**

Travelers is integrating AI throughout the software development lifecycle, the sequence of stages by which software gets made, according to Anthropic's case study of the company. The stages named are discovery, design, build, test and deployment. The same case study says that Claude supports faster prototyping and smarter analysis across the Travelers enterprise.